**My agent stops after one draft and I keep nudging it to improve. Can Claude Managed Agents keep it revising toward a target by itself?**

Yes, by giving the session an outcome. In Claude Managed Agents (beta, header `managed-agents-2026-04-01`), an outcome states two things: what the end result should look like, and how its quality is measured. With those in place, the agent works toward the target, evaluates its own progress and iterates until the outcome is met, within the iteration limit you allow. For a discounted cash flow (DCF) spreadsheet, the target might be "Build a DCF model for Costco in .xlsx", and the quality measure would be a rubric of criteria that the file has to satisfy.